Sending a template message and confirming its delivery can be requested of Claude in one sentence: "Send the `order_shipped` template to +14155550123 on WhatsApp, then check if it was delivered." Asking what is needed to set up a 10DLC sender in the US, 10DLC being one SMS number type, is another suggested request. Both examples come from the listing for Sent, Claude's connector for SMS, WhatsApp and RCS messaging.